**What's the right command to sign out of Anthropic's `ant` CLI, and how do I clear all of my profiles rather than just the current one?**

Use this form on Linux and macOS:

```sh
env -u ANTHROPIC_BASE_URL ant auth logout          # active profile's tokens
env -u ANTHROPIC_BASE_URL ant auth logout --all    # every profile
```

The first line deletes the tokens of the active profile, the saved login that `ant auth login` created. Adding `--all` deletes every profile.

Keep the `env -u` prefix. From `ant` 2.9.0, logout also revokes the tokens. It does so at the `base_url` saved in the profile, or else at the address in `ANTHROPIC_BASE_URL`. If that variable names a proxy or gateway, a plain logout hands it your tokens. The prefix removes the variable for that one command.